Priya, a business analyst, connected Claude Code to many external tools through MCP servers, and their descriptions took up a large share of the context window before she had asked anything.

Claude Code 2.1.7 enabled MCP tool search auto mode by default for all users. When MCP tool descriptions exceed 10% of the context window, they are automatically deferred and discovered via the MCPSearch tool instead of being loaded upfront. The purpose is to reduce context usage for users who have many MCP tools configured, which describes Priya's setup. She did not have to switch anything on, since the mode became the default in that release. A user who does not want this behavior can disable it by adding `MCPSearch` to `disallowedTools` in their settings.